**Why are Claude apps gateway admin keys lists with names?**

*I assumed the Claude apps gateway had one shared admin API key. Why does `gateway.yaml` want an array with an `id` on every entry?*

It accepts several named static keys, and the shape serves two purposes.

```yaml
admin:
  write_keys:
    - { id: terraform, key: "${GATEWAY_ADMIN_WRITE_KEY_TF}" }
    - { id: ci,        key: "${GATEWAY_ADMIN_WRITE_KEY_CI}" }
```

The `id` makes each key attributable. The audit log records it as `admin-key:<id>`, so actions by the first key above appear under `admin-key:terraform` and those by the second under `admin-key:ci`.

The array exists for rotation. Add the new key next to the old one, roll your clients over to it, and then remove the old entry. Clients send the key in the `x-api-key` header.